**Q: The name `write:connector_requests` suggests it only answers requests. So how would I lift a block through the Connectors API?**

With that same scope. Despite its name, `write:connector_requests` does two jobs on an Enterprise Admin API key: it approves and denies members' connector requests, and it sets and removes blocks.

Its read counterpart has a different stem, `read:connectors`. That scope reads your organization's connectors, what each custom role allows on them, members' connector requests, and existing blocks. The write scope doesn't cover read endpoints, so a script that lists the current blocks before removing one should hold `read:connectors` as well. The Connectors API is in beta.